A charge that hit twice, a bill that has crept up, and a total of spending spread over several accounts are all things Claude can surface once bank and card accounts are connected. A spending chart or a calendar showing what's due can be built as well. Anthropic listed these abilities on November 5, 2026, when it announced the beta of Personal Finance in Claude.